An associate at an investment bank expects her company profile to hold a deal history, a peer valuation grid and a list of owners that is mostly names. She wonders whether the text-heavy grid needs different handling from the numeric ones. Under the tear-sheet skill in the S&P Global plugin (anthropics/financial-services on GitHub), it does not. The skill tells Claude to build all tabular data with one function, `createTable(...)`, including financial summaries, trading comps, M&A activity, relationship tables and funding history.

Non-numeric tables such as relationships or ownership still come out correctly, because the function right-aligns only cells that contain numeric values. One option concerns her template: M&A activity tables in the IB/M&A template are built with `{ accentHeader: true }`, which fills the header row with the accent color.

```javascript
createTable(headers, rows);
createTable(headers, rows, { accentHeader: true }); // M&A activity, IB/M&A template
```